**The memory limit per memory store**

The memory limit on a Claude Managed Agents memory store (beta) is 10,000 memories per store. Once a store reaches it, writes to new memories fail. That covers direct `POST /v1/memory_stores/{memory_store_id}/memories` calls, which create a memory, as well as the agent's file writes to unmapped paths. Memories already in the store are unaffected: they can still be read and edited.